**Q: Some of my variants came back as "skipped" and others as failed. Aren't those basically the same thing under two labels?**

They are different facts in the design-space-explore skill of Anthropic's Claude for Manufacturing plugin. A failed variant, `status: regeneration_failed`, reflects a model limitation discovered at generation time. A skipped variant is a configuration that was never viable to attempt. Skips come from the skill's parametric check, which can find that a parameter you asked to vary isn't actually driving the CAD model. Variants that would have varied only that parameter are recorded as `status: skipped`, and their `status_detail` points back to `requested_not_driving`. So a skip tells you about a requested parameter that doesn't drive the model, while a failure tells you about a rebuild that was tried and went wrong.